Two subagents and one advisor model can be carried over when a Claude Managed Agents (beta) agent leaves the `coordinator` type, provided that the update states them again. Each subagent is an entry with `"type": "agent"` and an `id` inside `subagents.predefined_agents`, and the advisor is an enabled setting with a `model`:

```json
{"multiagent": {"type": "multiagent_20261001", "subagents": {"type": "enabled", "predefined_agents": [{"type": "agent", "id": "agent_01J8XkN5uT3vHpLqRfWdY2"}, {"type": "agent", "id": "agent_01HqR2k7vXbZ9mNpL3wYcT"}]}, "advisor": {"type": "enabled", "model": "claude-opus-5-6"}}}
```

The result is a `multiagent_20261001` agent, a type supported everywhere Managed Agents runs except Amazon Bedrock. It can also start workflow runs and define subagents itself, since the omitted settings default to enabled.